**Q: `user_profile_id` is listed as optional, so I figured I could create our customer's key without it now and add the profile afterwards. That works, doesn't it?**

It doesn't. On the Anthropic Terraform provider's `anthropic_external_key` resource, which manages a CMEK external key config, `user_profile_id` binds the key to a user profile, the object that represents one of your customers. Leave it out only for your organization's own key, never for a customer's key.

A key created without a user profile ID can't be attached to a Workspace that has a user profile, and a user profile can't be added to the key later. For a customer's key, the ID of that customer's user profile has to be set when the key is created.